Tool runner is the name of the Claude Platform helper that takes over the `tool_use` loop. It executes the tools that Claude calls, formats their results, and manages the conversation automatically. For most tool use implementations it is the better choice than code that checks for `stop_reason: "tool_use"` in each Messages API response, runs every tool, and sends the results back by hand.